**Code review: adding Claude Code configuration to the repository**

This pull request adds a project-scoped MCP server in `.mcp.json` and a checked-in `CLAUDE.md`. Four comments follow.

**1. Relative path in `args`.** The server's `args` contains `./tools/server.js`. Claude Code resolves relative paths in `command` and `args` from the launch directory, regardless of where `.mcp.json` sits. A teammate who starts Claude Code from a subfolder gets a path that doesn't exist, and `/mcp` will show the server as failed. Please use a path that doesn't depend on the launch directory.

**2. Onboarding note for approval.** In interactive terminal sessions, servers from `.mcp.json` can need a one-time approval. Tell the team that a server shown as pending approval in `/mcp` calls for a restart and an approval at the prompt. Anyone who already declined should run `claude mcp reset-project-choices` before restarting and approving.

**3. A prohibition written as guidance.** The `CLAUDE.md` includes this line:

```text
Never run the deploy script.
```

`CLAUDE.md` explains how the project works so that Claude decides well. It suits what a new teammate would be told: conventions, build commands, where files belong. To block an action, use permissions or hooks. Note the limit, though: a Bash or PowerShell permission rule may not catch the same command phrased differently, so it isn't a security boundary.

**4. Derivable content.** Much of the file restates the folder layout. Run `/doctor` in a session; it flags checked-in `CLAUDE.md` content Claude can derive from the codebase. The same checkup covers installation health, invalid settings files, unused extensions and duplicate subagent names within a directory, and it asks before applying the fixes it proposes.